**Work a waiting spare has not done yet**

While a spare Claude Code process waits for a session, its SessionStart hooks have not run, its stdio MCP servers have not started, and it has loaded neither CLAUDE.md nor git context. It also hasn't moved into the session's working directory. In the TypeScript Agent SDK, where the alpha `prewarm()` function (v0.3.282 or later) creates spares, all of these steps are deferred until the application calls `claim()`, the method that supplies that working directory and binds the spare to a session.